**Does Claude work out the probability of success itself when it preps a client review?**

It isn't supposed to. In Claude for Financial Advisors, the pre-meeting template says the plan snapshot's figures appear "exactly as the planning platform returned them, never recomputed." The snapshot names the planning platform and the date the plan was last updated. It then shows net worth as a total with its assets and liabilities, probability of success as a percentage, and the household's goals, each with a name, an initial expense and a starting year. All of those numbers, the success percentage included, come from the planning platform.